**Q: Programmatic tool calling and context editing both shrink tool output in a Claude conversation, so aren't they the same thing under two names?**

They differ in timing: one prevents, the other cleans up. With programmatic tool calling, Claude writes a script that calls several tools inside Anthropic's code execution sandbox. The intermediate results of those calls never enter the conversation history, which is where the context saving comes from.

Context editing works on `tool_result` blocks that are already in the history. It removes old ones after they have served their purpose, without a restart.

On the Claude API, use programmatic tool calling for call chains that can run as a single script, and context editing for long conversations whose early results are no longer relevant.